`async_tools` takes `{ type: "enabled" }` on Claude Managed Agents session creation and lets the agent go on working, and read messages, while its tool calls are still running. Omitting the field leaves the feature off for the life of the session, since it is create-only. Enabling it also changes how the client answers calls, so client code has to be written with that mode in mind.

```ts
// TypeScript SDK
const session = await client.beta.sessions.create({
  agent: agent.id,
  environment_id: environmentId,
  async_tools: { type: "enabled" },
});
```